Two things sit on Hannah's desk: a note with her firm's current lawyer headcount, and the checklist her litigation group uses for house style. She is a paralegal organizing the firm's legal assistant setup and cannot tell whether both belong in the same file.

In Claude for Legal they belong in different places. The Company Profile, the file shared by all Claude for Legal plugins, holds the facts that are true regardless of which plugin is in use. Headcount is such a fact, so it goes in the profile's size field. Per-plugin practice profiles live alongside that file, in each plugin's folder, and they cover playbooks, review frameworks, house style and matter workspaces. Hannah's style checklist therefore goes with the practice profile in the folder of the plugin it applies to.